**Breaking a big job into steps for Claude**

*My habit is to feed an assistant one small instruction at a time: search first, then read my file, then calculate. Is that still necessary with chat and Cowork combined?*

You can drop that habit. In the unified Claude experience, where chat and Claude Cowork share a single conversation, you give Claude a multi-step task and it works through the steps on its own. Those steps can include searching the web, reading your files, running code, and putting the results together. You don't need to split up the work yourself. A good request names the outcome, the format you want, and the files, links, or apps that Claude should use.